**Q: Where does a program get a record of what happened in a Claude organization? I looked at the Admin API and that seems to be about managing members.**

Use the Compliance API. Reading activity records is its job, which makes it the API for auditing a Claude organization from code.

How much it reads depends on the kind of organization. In Claude Enterprise, the organization type for using Claude apps such as claude.ai, the Compliance API also reads chats and files. In a Claude Console organization, the type for building with the Claude API, it reads activity records. There is a timing condition on the Console side: the Console Admin API key has to be created after the Compliance API is turned on. With a parent organization, the Compliance API is turned on once and applies to every linked organization.